**Tool call came back from the Messages API and I ran my search. What exactly goes into the second request? Python.**

Find the `tool_use` block by iterating, since it isn't always first in `response.content`. Append Claude's turn, then a user message whose `ToolResultBlockParam` carries your list of `search_result` blocks (your citable content). Call `client.messages.create` again for the cited answer. Below, `client` is an `Anthropic()` instance, `response` is the first reply, `messages` is the conversation, and `search_knowledge_base` returns the blocks with citations enabled.

```python
from anthropic.types import ToolResultBlockParam

tool_use = next((block for block in response.content if block.type == "tool_use"), None)
if tool_use is not None:
    results = search_knowledge_base(tool_use.input["query"])
    messages.append({"role": "assistant", "content": response.content})
    messages.append({
        "role": "user",
        "content": [ToolResultBlockParam(
            type="tool_result", tool_use_id=tool_use.id, content=results
        )],
    })
    final_response = client.messages.create(
        model="claude-opus-5", max_tokens=1024, messages=messages
    )
```